Lucia, a student writing her first C++ video program, already has an empty window on screen and a participant in the session. Her question is how to get that person's picture into the window without converting frames herself.

The Canvas API of the Zoom Video SDK for Windows covers this, and the Zoom plugin's video-sdk/windows skill recommends it for remote users. Its pattern takes the user's canvas and subscribes it to a window:

```cpp
IZoomVideoSDKCanvas* canvas = user->GetVideoCanvas();
if (canvas) {
    ZoomVideoSDKErrors ret = canvas->subscribeWithView(
        videoWindow_,
        ZoomVideoSDKVideoAspect_PanAndScan,
        ZoomVideoSDKResolution_Auto
    );
}
```

The first argument, `videoWindow_`, is an `HWND`, a Windows window handle. The second sets the aspect mode and the third sets the resolution. The call returns a `ZoomVideoSDKErrors` value, which the pattern compares with `ZoomVideoSDKErrors_Success`. With several participants, the skill says each user needs their own `HWND`.